A green "Connected" badge appears in an e-commerce returns assistant as soon as a merchant's shop token has been saved. Support tickets show that some merchants see the badge even though they pasted an expired token.

The badge trusts the wrong signal. In Claude Managed Agents, vault credentials of every type, MCP and environment-variable alike, are stored as provided and are not validated until session runtime. A successful create call shows that the vault (the platform's credential store) accepted the value. It says nothing about whether the shop's API will.

The developer should label that state "Saved". To earn "Connected", the app can create a short session with the vault in `vault_ids`, have the agent make one harmless call to the shop, and check the outcome. An invalid credential surfaces there as an authentication or downstream error, which is emitted during the session without stopping it.